**Test plan for a tool-confirmation handler**

The handler under test reads the event stream of a Claude Managed Agents (beta) session and sends `user.tool_confirmation` events, which allow or deny tool calls that are waiting for approval. Each case names an input and the behavior to assert.

*Case 1: a call held by `always_ask`.* Feed in this `agent.tool_use` fixture and assert that the call is queued for a decision.

```json
{
  "type": "agent.tool_use",
  "id": "sevt_01def...",
  "name": "bash",
  "input": {
    "command": "pip install -r requirements.txt"
  },
  "evaluated_permission": "ask",
  "evaluation": {
    "type": "always_ask"
  },
  "processed_at": "2026-03-25T14:01:45Z"
}
```

*Case 2: unfamiliar values.* Replace the `type` in `evaluation` with an unknown string, then repeat with an unknown `reason_code`. The handler must tolerate both.

*Case 3: a server denial.* Supply a call that the server denied under the `auto` policy, where the server evaluates each call itself. Assert that no confirmation goes out. Such a denial is beyond the client's power to reverse, and the attempt draws a 400 error.

*Case 4: a mixed idle event.* Supply `session.status_idle` with `stop_reason.type` equal to `requires_action`, the signal that the session has no other work and calls are still waiting. Put two IDs in `stop_reason.event_ids`: one `ask` call and one custom tool call that needs only its result. Just the first should be confirmed.

*Case 5: no idle event.* Simulate a session with async tools, where `session.status_idle` might never be emitted. Assert that the handler answers from the tool-use event's own ID. It also must not assume ordering, since an allowed call can begin while an earlier one remains unanswered.

*Case 6: a batch.* Queue three decisions and send them in one `events` request, which the API permits. For an allowed custom tool, assert that the application runs it and sends the result. The session continues once all blocking calls are resolved.